**File size cap in the knowledge-wiki quickstart**

The knowledge-wiki quickstart in anthropics/claude-quickstarts keeps its wiki as markdown files in a Claude Managed Agents memory store, and its README notes that a file in the store is capped at 100 KB. On a larger corpus, two files reach the cap sooner: the main company's entity page and the red-flags file, `escalations.md`. They then have to be split into linked files.